"Buy usage credits" is the button in Claude's Settings > Usage page for purchasing the credits that cover usage beyond a Pro, Max, or Ultra plan's limits. After enabling usage credits, the subscriber needs to make this purchase: click "Buy usage credits," choose the amount, then click "Continue." The expiration date for the purchase is shown before the subscriber confirms.